**Q: We've had a long Claude Tag thread going about a billing dispute, and our admin only connected Stripe partway through. Do we have to abandon the thread so Claude can use Stripe?**

A: You can stay in the thread. In an existing thread, ask Claude to use the service by name, for example:

```text
@Claude use Stripe to check this customer's subscription.
```

New threads behave differently: they pick up the Claude Tag Stripe connector on their own, so that extra step isn't needed there. In both cases the thread should be in a channel where the Stripe connector is on, since those are the channels where Claude can answer billing and subscription questions through Stripe.